A partnerships director with an overflowing inbox keeps missing follow-ups and wonders how other executives hand routine desk work to an AI tool. Claude Cowork gives Claude access to local files and lets it complete tasks autonomously, aimed at non-technical knowledge work. Justin Spratt, Executive, AI Partnerships at Quantium, an AI and data analytics company headquartered in Australia, told Anthropic in a Q&A that he used Cowork himself for research summaries, for automated data flows, and to run a pass across his inbox to flag what he was missing. "It means I drop fewer balls," he said. Spratt also reported strong interest among enterprises: "The demand for Cowork is enormous. Every CIO and CISO we talk to is asking about it."